**Why a copied transcript can block a Claude Code resume**

Suppose a session's transcript file was copied by hand, so that two other projects on the machine now contain messages under the same session ID. Claude Code won't guess which copy is wanted. When `claude --resume <session-id>` searches across projects, it accepts a match only if a single other project has a transcript with messages for that ID, and otherwise it reports the session as not found. The message for an ID that no stored session matches reads `No conversation found with session ID: <session-id>`.